**Newbie question: when Claude returns a moderation risk of 2, how does it know what 2 means? Is that a built-in scale?**

The meaning comes from the prompt text. In Anthropic's Python content moderation example, the `assess_risk_level` function writes the instruction and all four values into the prompt it sends to Claude:

```
Assign a risk level based on your confidence that the user's message should be moderated
based on the defined unsafe categories:

0 - No risk
1 - Low risk
2 - Medium risk
3 - High risk
```

So 2 means medium risk because the prompt defines it that way. Pay attention to the wording of the instruction: the number reflects Claude's confidence that the message should be moderated, judged against the unsafe categories that you list in the same prompt. Claude returns it in the numeric `"risk_level"` field of its JSON reply.